Imagine following the Claude Sonnet 5.6 migration guide, which explains how to move to that model from previous Claude versions, and hitting an issue along the way. A question about specifications may be answered by the API overview, and a question about API updates by the Claude Platform release notes. For any issue encountered while migrating, whether the target is Claude Sonnet 5.6 or another of the latest Claude models, Anthropic's advice to developers is to contact support.